**Where gateway credentials are entered in Claude Desktop on 3P**

Connecting Claude Desktop on third-party (3P) to a self-hosted LLM gateway means supplying a credential and an auth scheme. With the **Static API key** credential kind, type the key, or a placeholder when the gateway has none, into **Gateway API key**. With **Helper script**, give the helper executable's absolute path. The scheme defaults to **Bearer** and can be switched to **x-api-key**. These fields, which single sign-on replaces with its own procedure, are on the **Gateway credentials** card. Reach it through **Developer > Configure Third-Party Inference…** and choose **Gateway** as the **Inference provider** under **Connection**.